Which link belongs in the onboarding checklist? That question stalled a team lead at a museum audio-guide company, where new engineers work on a service that has Claude on Amazon Bedrock write exhibit narration. Every other AWS entry in her checklist points to docs.aws.amazon.com, and she wants the entry about costs to match.

AWS's pricing documentation for Amazon Bedrock is the Bedrock pricing guide, which is part of the Bedrock user guide. Its address is https://docs.aws.amazon.com/bedrock/latest/userguide/bedrock-pricing.html.

It is a separate resource from the Amazon Bedrock pricing page at https://aws.amazon.com/bedrock/pricing/, although the names are close. Both are listed for teams like hers that reach Claude through the `bedrock-runtime` endpoint with the `InvokeModel` or `Converse` API. Since her checklist collects AWS documentation, the user guide address is the one she adds.